**Claude Ship keeps billing after usage credits are turned off**

Claude Ship agents, the Code Review, PR Steward, and Claude Approvals agents for GitHub pull requests on Team and Enterprise plans, are paid for through usage credits. Switching off usage credits under **Organization settings > Usage** does not halt them. Any agent that is on keeps running and keeps billing the organization. Its charges stop only when the agent itself is turned off.